When a Play Store search for "Claude by Anthropic" turns up nothing, three things are worth checking: the region the person is in, the device, and the Android version. An unsupported region, an unsupported device, or an Android release earlier than 8.0 Oreo can each explain why the Claude for Android app cannot be found there.